"It's revoked, so are we done?" a developer at a property management company asked after an administrator removed a trusted certificate that no one on the team remembered adding. The certificate belonged to the link between Claude and the company's work-order server.

On an MCP tunnel in Claude Enterprise, revoking is not always the end. When nobody can account for a certificate authority (CA) listed on the tunnel's page, the team works with an Owner through the "Revoke an unused certificate" procedure. Its first check rules out a harmless cause: an old CA that one of the installs still serves.

If that check leaves the CA unexplained, the team also follows the response for a compromised MCP tunnel, and this applies even when the Owner has already revoked it. Notifying the Anthropic account team of a suspected compromise is the company's responsibility.